If you want to keep extra binaries off a self-hosted worker host for Claude Managed Agents (beta), the Python and Go SDK workers fit, because their standard libraries unpack archives for them. Only one SDK worker asks for more: the TypeScript one. A host running it must have `unzip` and `tar` reachable through `PATH`, along with a Node.js release of 22 or newer. Whichever language you choose, the host runs Linux or macOS and provides `/bin/bash`.